While reviewing traces from a market research system on Managed Agents, Ingrid finds agent work nested under other agent work, two siblings that look like duplicates, and one trace with no request at its top. She files all three as bugs.

Each is expected in the Claude API's OpenTelemetry output. A turn is the agent's work on a session thread for one trigger, recorded as an `anthropic.session.turn` span. When a turn on another thread starts it, or that turn's reply does, the other turn's `anthropic.session.turn` span is its parent. A retry after a `session.thread_status_rescheduled` event takes the same parent as the retried turn's span, which explains the siblings.

A turn started by anything other than a session request, another thread's turn or a retry, such as the end of a workflow run, has no parent. Its span starts a new trace.